Demo day for a customer-survey analyzer is close, and the developer wants to show a friendly pilot customer paying for Claude usage from its own organization. He plans to send the link the moment the app is registered.

Linked billing, a beta feature of Claude Platform OAuth, is built in this order:

1. Set up the OAuth app, the product's registration with Anthropic.
2. Link and bill a test customer.
3. Test and publish the app.

There is a catch before step 2. Until the app is live, only its test users can link it. The person who will approve on the pilot customer's behalf, someone with the Admin or Billing role in that Claude organization, must be added as a test user first.

The beta's endpoints, parameters, and behavior can change, and it might not be suitable for production use.